Creating, reading and changing a Claude Tag Slack channel all produce one Rust type, `BetaClaudeTagSlackChannel`. Creation posts to the collection path `/v1/organizations/claude_tag/slack_channels`. Reads and changes address one channel at `/v1/organizations/claude_tag/slack_channels/{id}`, using `GET` and `POST` respectively. The Anthropic Rust SDK calls these beta operations `create(SlackChannelCreateParams)`, `retrieve(SlackChannelRetrieveParams)` and `update(SlackChannelUpdateParams)`, all on `client.beta().organization().claude_tag().slack_channels()`.

```rust
// params: SlackChannelUpdateParams
client.beta().organization().claude_tag().slack_channels().update(params).await
// returns BetaClaudeTagSlackChannel
```